At $3 per user each month, nonprofits based in low- or middle-income countries can buy Claude seats under the price called "Nonprofit access"; the other rate, "Nonprofit standard", is $8 per user each month. Both rates belong to the Team plan of Claude for Nonprofits, which needs at least 2 seats and serves purchases of up to 150. Neither figure includes applicable tax. Anthropic may change the prices and plans at its discretion, and the plan is subject to usage limits.